The Skills API, through which Agent Skills are uploaded and versioned for a workspace, does not currently provide usage analytics. An organization that wants visibility into Skill usage should implement application-level logging, meaning logging in its own application code. That logging should track which Skills are included in the requests sent to Claude, and it supports the monitor step of the Skill lifecycle.